**I gave my self-hosted Claude Managed Agents Compose stack its own project name. Can I paste the data-deletion commands as they are?**

No. Run unchanged, they can erase data that belongs to a different stack. Make two adjustments first: export your Compose project name as `COMPOSE_PROJECT_NAME`, and change the volume filter `label=cma-server.project=cma-server` so that your name replaces the `cma-server` that follows `project=`. For a project called `my-agents`, the sequence is:

```bash
export COMPOSE_PROJECT_NAME=my-agents
docker compose down --remove-orphans -v
docker volume rm $(docker volume ls -q --filter label=cma-server.project=my-agents)
```

The label key, `cma-server.project`, stays as it is, and only the value changes. The `down` command deletes the database, and the `docker volume rm` command deletes the volumes holding session files. Both deletions are permanent.